The `planning-goals` flow is a shopping flow in anthropics/commerce-agents that uses `search_products` along with the presentation tools `present_plan` and `present_guide`. When the commerce-builder plugin's `/add-commerce-flow` command adds it to an agent, the command asks for starter eval cases that pin three behaviors. The plan renders in `present_plan`, checked with `ui_components`. Fan-out searches fit within `max_tool_calls`. The budget holds across the steps.